**The `context_usage` field on `SDKAssistantMessage`**

`context_usage` is a structured copy of Claude Code's `/context` report, typed `SDKContextUsage`, and requires Agent SDK v0.3.232 or later. Sending `/context` as a prompt through the TypeScript Agent SDK produces an assistant message whose `message.content` holds the markdown table, with `context_usage` attached to that same message. No other assistant message has the field, and earlier versions send the table without it. Read the field when present and fall back to the markdown otherwise.

```typescript
for await (const message of query({ prompt: "/context" })) {
  if (message.type === "assistant") {
    console.log(message.context_usage ?? message.message.content);
  }
}
```